A terminal assistant for system administrators prints Claude's answers as they arrive. Its author assumes that switching to a backup model would mean closing the stream and opening another.

Client-side fallback, a beta SDK middleware that retries refused Messages API requests on the next listed model, adds the fallback model's events to the stream already open. He streams as usual and reads the serving model from the final message. In this Python example, `state` remembers the model that took over the conversation.

```python
from anthropic import Anthropic, BetaFallbackState, BetaRefusalFallbackMiddleware

client = Anthropic(
    middleware=[BetaRefusalFallbackMiddleware([{"model": "claude-opus-4-8"}])],
)
state = BetaFallbackState()

with (
    state,
    client.beta.messages.stream(
        model="claude-opus-5-5",
        max_tokens=1024,
        messages=[{"role": "user", "content": "How do I harden an SSH server?"}],
    ) as stream,
):
    for text in stream.text_stream:
        print(text, end="", flush=True)
    response = stream.get_final_message()
print("\nServed by", response.model)
```

Some refusals aren't retried in a stream, so the stop reason still needs checking.